**How do I check that Notion is working in Claude Tag?**

*I clicked Connect on the Notion connector and it saved. How can I tell it's really live?*

Go to a channel where the connector is on, start a new thread, and ask:

```text
@Claude what can you access from this channel?
```

Notion appears in Claude's list once the connector is live. Use a new thread for this test, since new threads pick up the connector on their own, while in an existing thread you have to ask Claude to use the service by name. Remember too that Claude can only reach the pages and databases shared with your Notion integration.